**Inheritance governs a channel once Claude Tag removes it**

Inheritance is how a Slack channel with no settings of its own gets its on/off value for Claude, for example from its Slack workspace. Removal through the beta Claude Tag API (Claude Enterprise organizations only) leaves a channel in exactly that position and doesn't alter the inherited value. When the value is off, Claude remains off in the channel. When it is on, Claude answers the next mention. Removal therefore isn't a way to keep Claude out; changing the channel's settings to turn Claude off is.